The message batch object is what `client.messages.batches.create` returns in the Claude API Python SDK after a set of PDF requests is submitted to the Message Batches API. Its arrival does not mean the PDFs have been analyzed, because batches process asynchronously. With `pdf_requests` as the list of batch entries:

```python
import anthropic

client = anthropic.Anthropic()
message_batch = client.messages.batches.create(requests=pdf_requests)
print(message_batch)
```

The application still has to check the batch's progress and fetch Claude's answers after processing ends.